**Q: Our people only work inside Claude Desktop, yet Claude for Government Analytics shows a Claude Code row with usage. And where's Cowork?**

Code sessions in Claude Desktop run on Claude Code, so the **By product** table on the **Analytics** page counts them in the Claude Code row. Any use of the standalone Claude Code command-line tool lands in that same row.

Cowork has no row of its own. Chat and Cowork activity in Claude Desktop is counted together in a single Claude Desktop row.

If you want to see which models were involved, look at the separate **By model** table, which lists each model used in the time window you selected.